Following an outage, a museum's developer noticed an odd, content-free request reaching the Claude review service roughly once a minute. A junk filter answered each with HTTP 400, and real traffic never came back.

Those requests are recovery checks from Inference hooks (Claude Enterprise only). Sustained failures trip a circuit breaker that halts enforcement. Beginning 3 minutes after the trip, Anthropic probes the AI security server, about once per minute at most, with the synthetic prompt that **Test connection** uses. Its `source.application` is `config-test`, it holds no user content, and it is signed like every other request. Any valid verdict resets the breaker and restarts enforcement, whether allow or deny. A webhook failure such as that 400 keeps the breaker tripped while the probes go on. The service should verify the signature and reply normally, even if it otherwise handles only files:

```json
{
  "action": "allow"
}
```